**Q: As I understand it, `datarobot-agent-llm-selection` can switch which integration my agent app uses, and not only swap the model. Correct?**

Correct. The `datarobot-agent-llm-selection` skill, part of the DataRobot Agent Skills plugin in the Claude marketplace, is for configuring LLM (large language model) integration in a DataRobot agent application. According to its description, it helps with two kinds of change. One is changing the LLM model. The other is switching between the LLM integrations that the project supports, and LLM Gateway is one example that the description names. Note the condition on switching: the choice is among integrations the project supports.